Product counsel at a bicycle parts company learns that another firm holds a patent close to a brake his own engineers are about to launch. He is not accusing anyone. He wants to know how his company's product lines up against someone else's claims.

The `/claim-chart` skill in Anthropic's claude-for-legal `litigation-legal` plugin addresses this posture directly. It notes that `ip-legal:fto-triage`, the freedom-to-operate (FTO) skill, uses the same mechanics from the potentially-accused posture. Its instruction to Claude reads: "If evaluating own product vs. a third-party patent, route to FTO and use this skill's format."

His matter therefore goes to `ip-legal:fto-triage`, while the layout comes from `/claim-chart`, where a claim is broken into elements, each element is mapped against a target, and every cell carries a pin cite, meaning an exact location such as a column and line or a page.